**What a remote MCP server should send when something fails**

An HTTP 500 response with an HTML body is the wrong way for a remote MCP server to report an error. The expected reply is a structured MCP error. Developers are asked to verify this when they deploy a streamable-HTTP server; it is the third item on the checklist in `remote-http-scaffold.md`, a reference file that belongs to the `build-mcp-server` skill of Anthropic's `mcp-server-dev` plugin.